**I'm new to design. Should I ask Claude to spread several colors evenly so the page feels balanced?**

An even spread is what the Claude Cookbook's frontend aesthetics prompt (October 2025) advises against. Its color and theme guidance says that dominant colors with sharp accents outperform timid, evenly distributed palettes. The same passage gives Claude three more instructions: commit to a cohesive aesthetic, use CSS variables so the colors stay consistent, and draw inspiration from IDE themes and cultural aesthetics. For your own request, ask Claude to settle on one overall look, let dominant colors carry the page, add sharp accents, and define the palette as CSS variables. If you need a starting point, mention an IDE theme or a cultural aesthetic you like, without dictating every detail.